Tomás builds a Claude connector for an expense tool. When a user sends a receipt, he wants the server to ask which cost center it belongs to in the same reply that tells Claude where to send the file. Claude rejects that reply every time.

The cause is in how uploads work under the experimental MCP File Uploads and Downloads extension (`io.modelcontextprotocol/files`). The server answers Claude's first `tools/call` with an upload request: a result whose `resultType` is `input_required`, with `requestState` and upload targets in its `_meta`. Claude refuses an upload request that also asks for other input, so `inputRequests` must be left out of it.

Tomás removes `inputRequests` and makes the cost center an ordinary tool argument, next to the file argument. A tool that moves a file shouldn't return input requests at all. The extension is a draft, and breaking changes are expected.